**Q: We use coding agents on my team already. Did Smartsheet set up anything structured with Claude Code, or did engineers just chat with it?**

Smartsheet's engineering team built a 9-agent SDLC template, where SDLC means the software development lifecycle. The template covers architecture planning, implementation, code review, merge request processing and accessibility remediation.

Drew Garner, Smartsheet's SVP of AI & Data Platform, described the change that Claude Code became central to as "a mental model shift from writing code to directing an AI team." He also said that Claude Code "works the way engineers already think" and that engineers picked it up organically.